**Q: Claude stopped answering in my project's main conversation. What now?**

Use **Restart Claude**, which is in the Advanced section of **Project settings**. It restarts the project conversation, the ongoing conversation where you send tasks and Claude starts a thread for each one, and it exists for the case where Claude stops responding there.

To reach it at claude.ai/code or in the desktop app, click the gear in the project header or select **Settings** in the project's sidebar menu, then go to Advanced. **Pause** is in the same section but does a different job: it interrupts work and blocks messages until you resume. Projects are in public beta on Pro, Max, Ultra, Team, and Enterprise plans.